**I thought the Claude Code status line was plain text only, but a coworker's has green and yellow bits. How?**

Those colors come from ANSI escape codes that the script includes in its output. `\033[32m` turns text green, `\033[33m` turns it yellow, and `\033[0m` resets to the default color. Claude Code's Bash example stores the codes in variables and prints with `echo -e`:

```bash
GREEN='\033[32m'
YELLOW='\033[33m'
RESET='\033[0m'
echo -e "${GREEN}+2${RESET}${YELLOW}~3${RESET}"
```

The Node.js example spells the same three codes with `\x1b`:

```javascript
const GREEN = '\x1b[32m', YELLOW = '\x1b[33m', RESET = '\x1b[0m';
```

End each colored piece with the reset code so the text after it returns to the default.